A file at `~/regulatory-legal-digests/reg-digest-YYYY-MM-DD.md` is the default home of a shareable Markdown regulatory digest, used when the plugin's CLAUDE.md has no `Digest output path`. The file is produced in addition to the chat copy, and only when at least one item ranks above FYI. A user who wants no file can set `Digest output → chat only` explicitly in CLAUDE.md. The skill behind this behavior is reg-feed-watcher, from the regulatory-legal plugin in Anthropic's claude-for-legal GitHub repository.